Guests of a boutique hostel will check their bookings after logging in with a Claude account. The developer has a Python route wired to the button and an empty function body.

That route is Step 1 of Sign in with Claude (beta), and it runs on each click: make new random values, store them with the browser session, and answer with a 302.

```python
def authorization_request() -> dict:
    state = secrets.token_urlsafe(32)
    nonce = secrets.token_urlsafe(32)
    code_verifier = secrets.token_urlsafe(64)
    code_challenge = create_s256_code_challenge(code_verifier)
    query = urlencode(
        {
            "response_type": "code",
            "client_id": CLIENT_ID,
            "redirect_uri": REDIRECT_URI,
            "scope": "openid email",
            "state": state,
            "nonce": nonce,
            "code_challenge": code_challenge,
            "code_challenge_method": "S256",
        }
    )
    return {
        "state": state,
        "nonce": nonce,
        "code_verifier": code_verifier,
        "authorize_url": f"{AUTH}/oauth/authorize?{query}",
    }


request = authorization_request()  # store it in the user's session
redirect_to = request["authorize_url"]  # 302 to this URL
```

`AUTH` is `https://auth.claude.com`, so the guest lands on `https://auth.claude.com/oauth/authorize`. `CLIENT_ID` and `REDIRECT_URI` are your app's values, and `create_s256_code_challenge` comes from `authlib.oauth2.rfc7636`.